**Questions and Answers: The Dropbox Plugin for Claude**

*What is it?*
It is a plugin in the Claude plugin marketplace that connects Claude to a user's Dropbox account. Through it, the user can find, inspect, organize, share and clean up content, save generated content and create sharing links without leaving Claude.

*What does organizing cover?*
Three operations are named in the plugin's listing: creating, copying and moving content. The organizing feature also includes async (asynchronous) job-status checks, which report on the status of a job.

*Can the plugin help gather files as well as manage them?*
Yes. Dropbox file requests are used to collect uploads, and the plugin can both create file requests and inspect them. The listing's sample wording is "Create a Dropbox file request for vendor invoices."

*How is cleanup phrased?*
One of the listing's examples reads, "Review duplicate exports in this folder and ask before deleting anything." The user names the folder's duplicate exports as the target and writes into the request that Claude should ask ahead of any deletion.

*What other requests does the listing show?*
Three more appear. "Find the Q4 planning deck in Dropbox." asks for a search. "Summarize this Dropbox file and tell me when it was last modified." combines a summary with a date about the file. "Create a shared link for the Launch folder." asks for a link to a whole folder. All five examples are written as plain-language sentences.